**Warnings about `-target` while retiring a bucket**

Seeing `-target` warnings from Terraform is normal when you strip only the roles and their policies from your Amazon S3 bucket's setup and leave the data alone. Read the plan, and answer `yes` only if each listed resource is an `aws_iam_role` or an `aws_iam_role_policy`. Applying later recreates the roles. For Enterprise Frontier Safeguards, in beta on Claude Platform, you get here through the removal command in your Terraform file's header; run it from the folder holding the file, with your original region and values.